Ten minutes with no event is enough to close an event stream on self-hosted Claude Managed Agents releases later than 0.16.0. A closed stream doesn't mean the turn has finished, and no error reaches the client. Update clients so that they open the stream again and list past events. Until that update ships, increase `limits.event_stream_idle_timeout`.